An IT administrator reviewing add-ons for her department asks one question of each: at which moments does it run on its own during a Claude session? Today's candidate is a plugin that provides memory across sessions.

The Kemory Plugin uses six hooks, each tied to a particular event. Two surround tool use: PreToolUse runs before a tool call, and PostToolUse runs after one. Two mark the edges of a session, with SessionStart running when a session starts and SessionEnd when it ends. UserPromptSubmit runs when a prompt is submitted, and Stop runs when Claude finishes responding. The plugin's Claude marketplace listing describes these as "hooks that keep recall quality improving". For her review, she can record all six names with their triggers as the Kemory Plugin's listed hooks.